**Q: A call we make is documented as failing from `limited` sandboxes with a key from any organization. It runs fine, and we trust the key's owner. Leave it?**

No, move it. In Claude Managed Agents (beta), calls in that category always have to leave the `limited` sandbox. Current success isn't a reason to keep one, because before December 14, 2026 the Claude API accepts many of the calls documented as failing. Trust isn't a reason either: adding an organization to your trusted organizations list lets its API keys and access tokens work in your sandboxes, but these calls are excluded.

While you build the list of calls to move, also add each call that uses another organization's key, including the ones that still work.